A running session in Claude Managed Agents (beta) can hold on to the limits its environment had before you tightened it, and it can do so until the session ends. Making the environment stricter is therefore only part of the job. Once the change is in place, start new sessions and stop the sessions that were already in progress.